**Q: How do I write if/else logic in an Agent Skill when it's all just Markdown?**

Use the conditional workflow pattern, which walks Claude through a decision point. The first step has Claude determine which type of task it's facing, and that answer routes it to a named branch with its own steps. Document modification shows the idea well: new content gets built from scratch with the docx-js library, while existing content is unpacked, edited as XML, validated after every change, and repacked.

```markdown
1. Determine the modification type:
   **Creating new content?** → Follow "Creation workflow"
   **Editing existing content?** → Follow "Editing workflow"

2. Creation workflow:
   - Use docx-js library
   - Build document from scratch
   - Export to .docx format

3. Editing workflow:
   - Unpack existing document
   - Modify XML directly
   - Validate after each change
   - Repack when complete
```